**The second session forgot a setting**

Ingrid develops lab software and split her Python Claude Agent SDK tool in two: one function runs the agent with edit tracking on, and another reopens the session to undo changes. The undo function passes only `resume=session_id` and fails with "File rewinding is not enabled".

File checkpointing backs up files before the Write, Edit, or NotebookEdit tools modify them. Enabling it on the original session isn't enough: a resumed session that performs the rewind must enable it too. Ingrid adds the option:

```python
async with ClaudeSDKClient(
    ClaudeAgentOptions(enable_file_checkpointing=True, resume=session_id)
) as client:
    await client.query("")  # Empty prompt opens the connection
    async for message in client.receive_response():
        await client.rewind_files(checkpoint_id)
        break
```

`checkpoint_id` is the first user message's UUID from the original run. TypeScript code sets `enableFileCheckpointing: true` on the resumed query, for example by reusing the original options: `{ ...opts, resume: sessionId }`.